At a marketing agency on a Claude Enterprise plan, the operations lead is sorting out which accounts the company holds and which belong to staff personally. A copywriter logged in to a stock-photo app using her Claude account, and the lead assumes that this connection counts as company property because the agency pays for Claude.

That assumption is wrong. With signing in to other apps with Claude, a beta feature, the link between the app and the Claude account belongs to the user, not to the organization, on Team and Enterprise plans alike. Two practical consequences sit alongside this: owners don't see a list of these apps, and removing the copywriter from the organization wouldn't unlink the app or close her account there. She would have to be removed from the app itself during off-boarding.